**Q: Figma and GitHub connectors for a pattern audit in Cowork. Why both?**

They answer different questions. In a pattern consistency audit, Claude Cowork hunts for every existing instance of a design pattern before you propose a new one. The Figma connector lets Claude search your component libraries and shipped files for each instance of the pattern. The GitHub connector lets it find where the pattern is implemented in the product and who owns that surface. You add one connector for each tool that you want Claude to use, so Figma and GitHub are connected separately, and you control the permissions and access.